Claude Approvals, the beta approval agent in Anthropic's Claude Ship, follows a policy file in the team's repo that offers several controls. A policy can go beyond file paths by using classifiers that the team defines. It can set how many people each change needs, require a person on sensitive code, and choose whether the pull request's author counts.